Tenants report broken heaters through a maintenance chat built on Claude Managed Agents. The developer's traces show what Anthropic's side did, but nothing for the moment when his own work-order tool runs.

He set up OpenTelemetry API tracing only. The Anthropic SDK in the application emits the `anthropic.custom_tool_use` span and the `CLIENT` span of each Sessions API request, and these appear only once SDK tracing is set up. The Claude API emits the `SERVER` spans.

With both kinds of tracing on, a request's SDK and API spans share one trace. Each client span, such as `anthropic.sessions.events.send`, has a `SERVER` span of the same name as its child. The client spans and the custom tool span can sit under a span from his own code, such as `POST /chat`.